**`session.updated` event (Managed Agents on Amazon Bedrock, beta)**

The `session.updated` event is emitted when an update to a Managed Agents session changed at least one field. The changed configuration takes effect from the next turn. Two fields describe the update itself: `processed_at` is the date-time at which the update was applied, and `sent_by` identifies the caller that made it. When no caller was recorded, `sent_by` is null.